**Matching a cloud bill to a Claude offering**

Where the charges should land is one way to pick a cloud route to Claude. If usage belongs on a Google Cloud bill, the offering is Claude Models on Google Cloud, which either Anthropic or Google operates. If it belongs in the Azure Marketplace and the application should call Azure-native endpoints, the offering is Microsoft Foundry.